**How does the cold-call drill in the Law Student plugin actually run, question by question?**

The `cold-call-prep` skill, part of the Law Student plugin in Anthropic's claude-for-legal repository, prepares a student for being called on in class without warning. In Step 3 of its workflow, the drill, Claude is told to use the `socratic-drill` pattern, which shares its name with the plugin's Socratic drilling skill. Claude asks Question 1 and then waits for the student to answer. If the answer is both right and well-reasoned, Claude acknowledges it and moves to Question 2. Both conditions matter for advancing this way, since the skill has separate instructions for answers that are right but sloppy, wrong, or stuck.